**Two things to convey on a customer-paid call: the payer and the person**

Charging an employee's Claude API request to their employer involves two separate identities. The payer is expressed by the user profile ID, which under Linked billing (beta on Claude Platform) has to be the profile linked to the customer's organization. The employee's own profile ID doesn't go on that request. Naming the person is optional: supply an opaque identifier, and never their name, email address or phone number. In the Python SDK, these arguments to `client.beta.messages.create` carry the two identities, the second through `metadata.user_id`:

```python
user_profile_id="uprof_01HV9Z",
metadata={"user_id": "u-5529ab"},
```